**How Claude gets prior filings and state bulletins for a reserve review**

To compare this quarter's reserves with earlier periods, Claude needs historical filings, and the review also draws on the newest state bulletins. In Claude Academy's reserve review workflow, both come from a data source that the organization's team runs itself as a custom remote MCP server. The workflow calls this server the organization's own NAIC connector. A team following the walkthrough has to host that server for Claude to retrieve the filings and bulletins through it.